`shared.anchor_task` is the `lesson.json` field where the `k12-lesson-plan-creation` skill, from Anthropic's anthropics/k12-teacher-skills repository, stores a science lesson's anchoring phenomenon. The value is an object with two fields. Its `teacher` field describes how to present the phenomenon without explaining it, and its `student` field states what students observe or do.

```
{teacher: <how to present it without explaining it>, student: <what students observe/do>}
```